**Claude Code has so many ways to extend it that I'm a bit lost. Do I choose one and stick with it?**

Real setups combine them, because each extension solves a different problem:

- **CLAUDE.md** handles always-on context that Claude sees every session.
- **Skills** handle on-demand knowledge and workflows.
- **MCP** handles connections to external services.
- **Subagents** handle isolation, working in a context separate from your main conversation.
- **Hooks** handle automation, running at lifecycle events.

One project might use CLAUDE.md for its conventions, a skill for the deployment workflow, MCP to connect to the database, and a hook that runs linting after every edit. Pick the mix based on your workflow.